Reaching the proxy of a Claude Enterprise MCP tunnel stack amounts to reaching your MCP servers, because the proxy never authenticates whoever is calling it. On Kubernetes, the Helm chart includes a rule that blocks every inbound connection to the pods where the proxy runs. That rule is the chart's NetworkPolicy, and its protection is conditional: it has effect only on a cluster whose network plugin enforces it. Verify the plugin's enforcement on the cluster where you deploy.